At a regional charity, program director Elena wants a quiet grants officer to be more visible to colleagues. She has typed "Improve communication" into his review, and she suspects he will not know what to do with it on Monday morning.

The `performance-review` skill in Anthropic's human-resources plugin advises making development actionable, and it uses that very phrase as its example of what to avoid. In the skill's tip, "Improve communication" is vague, while "Present at the next team all-hands" is actionable. The second version names a concrete thing to do and an occasion for doing it.

Elena can replace her phrase with a step of that kind. The manager review template, produced by `/performance-review manager` followed by the employee's name, has two places for it: Areas for Development, which asks for specific, actionable guidance, and the Actions column of the Development Plan table.